For two years Marisol has sold printable wall art, and her research sits in a spreadsheet file she exported from eRank, cluttered with duplicates and phrases she no longer targets. She would like one tidy list she can call up whenever she writes a listing.

The Keyword Research for Etsy plugin for Claude includes a skill called keep-keyword-list for this. It saves, shows or cleans up the seller's own Etsy keyword list, which is kept in MakeBox, and it accepts phrases pasted from an eRank export. The skill is meant for when a seller wants to save keywords, import an eRank CSV or see saved keywords. Marisol can paste her exported phrases to save them, ask to have the list cleaned up, and later ask to see what she has saved.